The example offer-package prompt for Claude Cowork reads:

```
Put together the offer package for our finalist. Fill out the offer fields for my review, draft a warm email to the candidate that sets up the call, and build a short HTML presentation I can screenshare on the offer call covering the role, the numbers, and why we're excited about them.
```

It is run against a working folder holding the offer files, and it asks for three outputs: filled offer fields, a candidate email, and a deck.